Two groups at an online retailer want tracing data from the same Claude API workspace. The operations team already receives it in one tool, and a data analyst would like a copy in another without taking the feed away from operations.

Both can have it. With the Claude API's beta Telemetry Destinations endpoints, an organization registers OpenTelemetry destinations, called telemetry destinations, and the API exports spans to them. Several destinations can cover the same workspace, and each of them receives that workspace's spans while the destination is enabled.

For the analyst, the organization registers a second destination that covers the workspace:

```
POST /v1/organizations/telemetry_destinations
```

The condition to watch is the destination's `state`. A caller can set it to `enabled` or `disabled`, and the API also disables an enabled destination on its own in some cases, so the new destination must stay enabled to receive spans.